**Q: Let me check my understanding before I run this. If I delete a chat with Anthropic's Compliance API, its messages and files go with it, and I can't get them back?**

A: That's correct on both counts. The Delete chat endpoint permanently removes the chat along with all of its associated messages and files, and Anthropic describes it as a destructive operation that cannot be undone.

```
DELETE /v1/compliance/apps/chats/{claude_chat_id}
```

The `claude_chat_id` path parameter identifies the chat to remove. If the goal is to remove one specific file instead of the whole chat, the Compliance API has a narrower endpoint, `DELETE /v1/compliance/apps/chats/files/{claude_file_id}`, which is just as permanent.